# The `gen_ai` content attributes on a Messages server span

`gen_ai.system_instructions` holds the system prompt of a Messages API request in a Claude API OpenTelemetry trace. Its companions are `gen_ai.input.messages`, which contains the request's messages, and `gen_ai.output.messages`, which contains the response. All three are found on the `anthropic.messages.create` server span, the span that the API emits for the request. They carry this text when the content mode is Full content, the mode that includes prompts and responses.